A developer of a podcast-editing assistant on Claude Fable 5.2 has five suspected reasons why earlier reasoning gets discarded. He is tempted to patch all five at once, which would hide which patch mattered. The project already has an eval.

With an eval in place, fixes for preserved thinking (the Claude API check that drops `thinking` blocks or fails requests after earlier turns are edited) can run as a hill-climb. The metric is the drop count. Each round makes one change, measures it, and then keeps or reverts it.

The Claude API skill's `hillclimb` subcommand is the loop to use, and this is how Step 3 of the `preserved-thinking-migration` workflow runs once an eval exists. He might first stop trimming old tool results, measure, and keep or revert that change before touching the re-rendered system prompt.